**Do subagent models need to support system messages too?**

*We run a Managed Agents setup whose subagents use different models from the main agent. I assumed a `system.message` is broadcast to all of them, so one unsupported subagent model would get it rejected. Should I audit every model?*

Only the primary model matters for this check. In Claude Managed Agents (beta), a `system.message` event, which appends system-level context mid-session, lands on the primary thread only. For that reason the API does not check subagent models.

If the agent's primary model does not support mid-conversation system injection, the event is rejected with the `model_does_not_support_mid_conversation_system` validation error. A subagent's model never triggers that error.

The broadcast assumption needs correcting in your design as well, since the event is not delivered to subagent threads.